Sending `anthropic-beta: files-api-2025-04-14` with a Claude Files API request selects the response shapes from the API's beta period. The Files API, which stores uploaded files for reuse by `file_id`, has left beta and requires no beta header. Requests that still carry this header keep succeeding and keep returning the beta shapes, so removing it is optional. An integration changes over when its developer drops this line:

```http
anthropic-beta: files-api-2025-04-14
```